Switching off MCP access for a particular organization is something admins can do, MCP being the Model Context Protocol. According to the Claude marketplace listing, the option is found on the order management platform that the connector links to Claude. That platform is Pipe17, and the connector listed for it is the Pipe17 connector.